**Self-hosted sandboxes and transcript storage**

Self-hosted sandboxes are a Claude Managed Agents setup in which you host only the sandboxes and Anthropic runs the rest. For transcripts, which are session histories, this setup counts as Anthropic running Claude Managed Agents: Anthropic stores them until you delete them. Legacy zero data retention (Legacy ZDR) doesn't cover these transcripts, with or without self-hosted sandboxes.